`REVIEW.md`, the review instructions in the GitHub repository anthropics/anthropic-sdk-go (the Anthropic SDK for Go), includes a rule about code comments among the issues to report as Important. A comment is reported if it restates the code. A comment is also reported if it runs past three lines on a symbol that is not public.